# Worked example: four messages to a chatbot that must call a tool

The SMS assistant in the Claude Cookbook "Tool choice" notebook (published May 15, 2024) runs on Claude Haiku 5.5 (`claude-haiku-5-5`) through the Anthropic Python SDK. It sets the Claude API parameter `tool_choice={"type": "any"}`, which requires a call to one of its tools: `send_text_to_user` or `get_customer_info`. Claude Opus 5.5, Claude Sonnet 5.5, and Claude Fable 5.1 reject this forced setting with a 400.

The system prompt sets the rules:

```python
system_prompt = """
All your communication with a user is done via text message.
Only call tools when you have enough information to accurately call them.
Do not call the get_customer_info tool until a user has provided you with their username. This is important.
If you do not know a user's username, simply ask a user for their username.
"""
```

The username rule also appears in the `description` field of the `get_customer_info` definition, which ends with "Only call this tool once a user has provided you with their username".

Each message was sent as a separate request:

1. **"Hey there! How are you?"** Claude Haiku 5.5 called `send_text_to_user` with a greeting and an offer of help.
2. **"I need help looking up an order"** No username was present, and the model texted: "I'd be happy to help you look up your order. Could you please provide your username?"
3. **"I need help looking up an order. My username is jenny76"** The precondition was met, and the model called `get_customer_info`. The function returned `jenny76@email.com` and three purchases.
4. **"askdj aksjdh asjkdbhas kjdhas 1+1 ajsdh"** The nonsense input still led to a tool call. Through `send_text_to_user`, the model said it had not understood and asked what the user needed help with.